**Is rerunning our Claude Tag scripts the only defense against manual edits?**

*We rerun them constantly because people tweak Claude's instructions by hand, and it's getting tiresome. We'd rather every change went through the scripts.*

Claude Tag read-only mode suits both of your complaints. Use it when people's changes keep undoing what your pipeline set, or when you want changes to Claude's settings to pass through the pipeline, meaning the scripts or Terraform configuration that call the Claude Tag API. Once an organization owner enables it in claude.ai, claude.ai and Slack refuse most manual changes, including edits to instructions. Some exceptions apply, such as editing what a Claude Tag Bundle holds. The Claude Tag API is in beta and open only to Claude Enterprise organizations.